**The `skill_id` path parameter of Delete Skill**

`skill_id` is the only path parameter of the Claude API's beta Delete Skill endpoint, `DELETE /v1/skills/{skill_id}`. It is a string, and it holds the unique identifier of the skill being deleted. An example value is `skill_01JAbcdefghijklmnopqrstuvw`. The format and length of these IDs may change over time, so that example shows one possible shape and not a permanent one.